# Decision Guide: Usability Choices in the frontend-design Skill

The frontend-design skill in Anthropic's claude-plugins-official repository settles several recurring choices that Claude meets when designing an interface. Each case below gives the situation and the skill's answer.

**A feature has an internal name and an everyday name.** Choose the one users understand. Naming follows the end user's perspective in simple language, not the way the system is built, so a user manages notifications, not webhook config.

**A confirmation message could use a fresh synonym.** Keep the original word. A "Publish" button leads to a toast (a short confirmation message) reading "Published." The skill describes interface vocabulary as signposting for someone navigating the product and says that people learn their way around through cohesion and consistency.

**An operation fails.** Give direction rather than mood. State what went wrong and how to fix it, using the voice of the interface and not that of a person. The skill's wording is firm: "Errors don't apologize, and they are never vague about what happened."

**A screen has nothing to show.** Treat the emptiness as an invitation to act.

**The brief is silent on mobile or accessibility.** The skill sets a quality floor to build to. It covers responsiveness down to mobile, visible keyboard focus, respect for reduced motion, visual accessibility and harmonious color palettes.

**It is tempting to point out that the baseline was met.** Leave it unsaid, because the skill asks for the floor to be reached without announcement.